**The rigor-matched solo control**

The solo control is a single frontier agent with `web_search` and `web_fetch`, used in the Claude Cookbook orchestrator-pattern notebook to price the alternative to a Claude Managed Agents (beta) team. It runs on the orchestrator's model, `claude-fable-5-1` by default. For the comparison to be fair, its prompt requires the team's verification standard: two independent fetches per fact, with conflicts re-checked and flagged. Without that requirement the frontier model reads a single source per fact and costs little, which reflects a lower-rigor product and not the same work at another price.